# Questions and answers: beta return types in the Anthropic Rust SDK

**Which type comes back from a beta token count?**
`BetaMessageTokensCount`. It is the awaited result of `client.beta().messages().count_tokens(MessageCountTokensParams)`, a call to `POST /v1/messages/count_tokens`. The non-beta `client.messages().count_tokens` uses the same path and returns `MessageTokensCount`.

**How does Rust code get model information through the beta namespace?**
It uses one of the two methods on `client.beta().models()`. For a known model ID, `retrieve(ModelRetrieveParams)` calls `GET /v1/models/{model_id}` and returns `BetaModelInfo`. For the collection, `list(ModelListParams)` calls `GET /v1/models` and returns `Page<BetaModelInfo>`.

**Which beta batch methods return a `BetaMessageBatch`?**
Three methods on `client.beta().messages().batches()` do: `create(BatchCreateParams)` at `POST /v1/messages/batches`, `retrieve(BatchRetrieveParams)` at `GET /v1/messages/batches/{message_batch_id}`, and `cancel(BatchCancelParams)` at `POST /v1/messages/batches/{message_batch_id}/cancel`.

**What do listing and deleting beta batches return?**
Listing with `list(BatchListParams)` calls `GET /v1/messages/batches` and wraps the batch type as `Page<BetaMessageBatch>`. Deleting with `delete(BatchDeleteParams)` calls `DELETE /v1/messages/batches/{message_batch_id}` and returns `BetaDeletedMessageBatch`, with `Beta` placed before `Deleted`.

**A call was moved from `client.messages()` to `client.beta().messages()`. What has to change around it?**
The code that names the result type has to change. For models, messages and message batches, the beta resource keeps the endpoint paths and the names of the params types, but its results are `Beta`-prefixed. A function written to accept `Message` now faces a `BetaMessage`.